A florist-delivery platform enrolled in Access Transparency before Anthropic introduced the tamper-evident log. Charting old events, its developer sees the log-position field missing from early rows and suspects a broken import.

The gap is expected. On the Compliance API's Activity Feed, an Access Transparency event lacks `transparency_log_leaf_index`, its position in the transparency log (beta), in only two cases. One is that the organization was not enrolled, either before enrollment or between an un-enrollment and a re-enrollment. The other is that the event was recorded before the organization's log was created, which covers the earlier history of organizations enrolled before the log was introduced, as this one was.

In such events the key is absent from the JSON and is not set to `null`. A robust verifier still handles an absent key and a `null` value the same way.